The wait of about 10 seconds when adding a brand with `quickdesign spy add` comes from one step. Before responding, QuickDesign's backend (the BFF) gathers the brand's first ads for the Spy Brands library: it tries the Meta API, falls back to Playwright, attaches creative previews, and upserts the results. That work happens inline rather than afterward, inside a function named `fetchEnrichAndSaveBrandAds()`.